**Q: Writing our version policy. Is there a floor on the Helm chart for Claude Enterprise MCP tunnels, and could it move overnight?**

**A:** The floor is Helm chart 3.0.0. Anthropic supports that version of the `tunnel` chart and every later one, so your policy can read "chart 3.0.0 or later". A chart below 3.0.0 falls outside the supported range.

The minimum can rise, but Anthropic gives notice before it raises it, so a change won't arrive unannounced. It makes sense to have the policy say that the number is revisited when such a notice comes.

To compare an install made with `helm` against the floor, read its chart version:

```bash
helm list -n mcp-tunnel
```